Nadia runs the gateway at a retail company and has carefully written a company status line and a pre-edit check in the Enterprise Admin Console. Developers say that both are absent once they log in to Claude Code, and it happens on every machine she inspects.

Her gateway configuration is the place to look. If **Gateway-managed Claude Code** is on with **Interactive sign-in** and no identity provider, the gateway's own settings apply after a developer runs `/login` in Claude Code. From then on, neither `hooks` nor `statusLine`, the two console settings that run commands on the developer's computer, applies on any computer.

Under that combination, adjusting individual laptops won't bring the two settings back, and neither will having Claude Code 2.1.336 or later, which they otherwise require. Nadia should confirm those three conditions before debugging her JSON.